# The common envelope of MCP requests and results

The Model Context Protocol (MCP) specification version 2026-07-28 runs over JSON-RPC, and a few shared types describe what every request and every successful result has in common.

On the request side, the shared type is `RequestParams`, the common params for any request. It declares exactly one field, `_meta`, and that field is mandatory. `_meta` is where clients and servers attach additional metadata to their interactions.

```ts
interface RequestParams {
  _meta: RequestMetaObject;
}
```

On the response side, `Result` lists the common result fields. Here `_meta` may be left out, while `resultType`, the string that tells the client how to parse the result object, is required. The index signature allows any further keys.

```ts
interface Result {
  _meta?: ResultMetaObject;
  resultType: string;
  [key: string]: unknown;
}
```

The two `_meta` fields therefore differ in type and in obligation: a request carries a required `RequestMetaObject`, and a result carries an optional `ResultMetaObject`.

`ResultMetaObject` builds on the base type `MetaObject`. It adds one named key, the optional `"io.modelcontextprotocol/serverInfo"`, which identifies the server software, and it accepts other keys as well. Those other keys are bound by all of the `MetaObject` naming rules. A prefix, for instance, should use reverse DNS notation such as `com.example/`, and any prefix whose second label is `modelcontextprotocol` or `mcp` is reserved for MCP.

Another common type, `Role`, concerns conversation content. It is defined as `"user" | "assistant"` and names the sender or recipient of messages and data in a conversation. The `audience` field of `Annotations` is an array of these values, as in `["user", "assistant"]`.